Ingrid's code-audit agent fans work out to as many parallel helpers as the platform allows. She also wants it to ask a more capable model for guidance midway through, so she drafted logic that always leaves one helper slot free for that question.

The reserved slot is unnecessary in Claude Managed Agents (beta header `managed-agents-2026-04-01`). A coordinator's specialists run as child threads, and a concurrency bound limits those threads. An advisor, declared as `{"type": "advisor", "model": ...}` in `multiagent.agents`, is a stronger model that the primary thread consults mid-turn. Each consultation runs as a short-lived platform thread, but advisor threads are exempt from the concurrency bound on child threads. A coordinator already at its child limit can still consult, so Ingrid can use every slot for specialists. The advisor's tokens are still billed in addition to the primary thread's.